Something odd is happening in a support engineer's monitoring: a Zoom lookup for a user keeps failing, yet every request shows as a success because the status code looks healthy. The integration talks to the Zoom GraphQL API (beta), and the Zoom plugin's GraphQL reference explains the mismatch. By its account, this API always returns HTTP 200. Failures are reported inside the response body, in an `errors` array, and never through the status code.

A check on the HTTP status therefore cannot tell a failed query from a good one. The code has to parse the JSON and inspect `errors`. The reference's Python helper does exactly that after its POST:

```python
result = response.json()

if 'errors' in result:
    raise Exception(result['errors'][0]['message'])

return result['data']
```